Better health outcomes in Burkina Faso, not the technology, should lead the story when the humanitarian sector discusses AI. On this view, STI (sexually transmitted infection) prevention and response worked, and better visualizations were the reason the organization knew it. The message is therefore that outcomes changed and "AI was a part of that," rather than "AI did this thing." The view is Kristy Crabtree's. She is Global Lead of Technology for Programs at the International Rescue Committee (IRC), whose Burkina Faso pilot built those visualizations as offline dashboards with Claude.